A backend engineer, Sofia, has been given a single secret string for her company's API and needs her Claude Code plugin to send it, without writing the secret into the plugin's configuration.

She can send it as a Bearer token, which the authentication reference in the plugin-dev toolkit's mcp-integration skill calls the most common token-based method for HTTP and WebSocket servers. In the MCP (Model Context Protocol) server entry, the token goes in an `Authorization` header that refers to an environment variable:

```json
{
  "api": {
    "type": "http",
    "url": "https://api.example.com/mcp",
    "headers": {
      "Authorization": "Bearer ${API_TOKEN}"
    }
  }
}
```

The URL is a placeholder. The user supplies the actual value in the shell:

```bash
export API_TOKEN="your-secret-token-here"
```

The configuration file holds only the reference `${API_TOKEN}`, while Sofia's secret stays in her environment.